**Continuing a session after a gateway spend block is lifted**

A Claude Desktop user who was stopped at a spend limit can keep working in the session they already had open. After the LLM gateway begins accepting requests again, their next message there succeeds. The blocked request is not sent again by the app in the meantime, because the gateway answered it with HTTP `402`, a status that Claude Desktop doesn't retry.